Within two years, an admin who runs an endpoint detection and response (EDR) sensor in the Claude Cowork virtual machine will have to deploy a re-signed package obtained from the vendor, which is the party that maintains it. The reason is the expiry of the package signature. That signature applies to the package file and not to updates the sensor fetches afterward. These rules belong to the Cowork EDR integration on Claude Desktop, a beta on Team and Enterprise plans.